**The multiagent roster in Claude Managed Agents**

A `multiagent` roster is the list of agents that a Claude Managed Agents coordinator can spawn as session threads. It is flat: 1 to 20 entries, and a roster agent cannot have a roster of its own (depth limit 1). The road trip planner quickstart has one entry:

```markdown
multiagent:
  type: coordinator
  agents:
    - ./plan-reviewer.md
```

That app's model picker overrides the planner only, and the reviewer thread always runs the reviewer agent's stored model.